An `image` content block is how the Claude API receives a picture inside a message. Its `source` object says where the image comes from, and the source's `type` takes one of three values. With `base64`, the encoded image is embedded in the request body. With `url`, the block points to an image hosted online. With `file`, it carries a `file_id` that the Files API returned after an upload. Amazon Bedrock and Claude Models on Google Cloud (Google managed) offer only the first.

```python
{"type": "image", "source": {"type": "url", "url": "https://platform.claude.com/docs/images/vision-example.jpg"}}
```